**Which tools should I hook up before asking Claude Cowork for a competitive comparison? Is HubSpot required?**

HubSpot is optional. You add one connector for each tool that you want Claude to work with directly, and permissions and access stay under your control. Three tools fit this task:

- **Google Drive** supplies your positioning doc, your messaging framework and the last comparison deck, so the new deck matches the old one.
- **Slack** covers the #competitive channel, where the question came in and where the answer goes back.
- **HubSpot** adds win/loss notes and deal context, so the comparison reflects what actually closes.